The operations manager of a mid-sized manufacturer has so far used AI for one-off chores and wonders whether peers have moved further. According to Anthropic's December 9, 2025 article on its 2026 State of AI Agents Report, they have. Anthropic says the findings of its survey, conducted with the research firm Material among over 500 technical leaders, show "a clear pattern": organizations were shifting from simple task automation to complex, multi-step workflows that span teams and business functions. For the manager, the contrast lies between an AI agent that handles one isolated task and one that carries a process through several steps and across departments. The survey found 57% of organizations already deploying agents for multi-stage workflows.